A freelance developer is building two small tools for a client whose staff make calls through Zoom. One shows each employee their own calls, and the other gives the office manager a view across everyone. She needs to know which permission each tool should ask for.

The partner-built Zoom plugin in Anthropic's knowledge-work-plugins GitHub repository answers this in its Classic OAuth Scopes reference, which cites Zoom's developer documentation at https://developers.zoom.us/docs/integrations/oauth-scopes/. An OAuth scope is a named permission tied to a set of APIs. For reading Zoom Phone data, the reference lists `phone:read`, described as "View your phone information", and `phone:read:admin`, described as "View all users' phone information". The employee tool matches the first description and the manager's tool matches the second. The file is `partner-built/zoom-plugin/skills/oauth/references/classic-scopes.md`.